**Your current network can't access this organization** is the page people see when an IP allowlist (beta) blocks their address. Two remedies are open to any blocked user. The first is to connect to a listed network, such as the office network or VPN, and click **Try again**, or reload the page when that button is absent. The second is to ask an admin or owner who is on a listed network to add the address. In a Claude Enterprise organization, unlike a Claude Platform one, that person must be an owner or primary owner.